Certificate files that UID 65532 cannot read are one thing to rule out in a Docker Compose setup, where the containers run as that user. Three other conditions apply to any deployment: a server certificate past its 90-day validity, a subject alternative name (SAN) that does not match the wildcard `*.<tunnel-domain>`, and a CA certificate that was never registered with Anthropic through the API. These four items make up the checklist for a failing TLS handshake in MCP Tunnels, which is in private beta.